Midway through the season, a ski resort's lift-ticket team freezes large code changes. Rather than edit the shared prompt for their Claude Fable 5.2 agent, a developer puts a restriction near the top. The prompt now holds both lines:

```text
No drive-by refactors, renames or cleanups

You are the owner and long-term maintainer of this codebase, and its design is up to you.
```

The next small fix still arrives with pricing helpers merged into one function. A rule that limits scope doesn't cancel the ownership sentence. When Anthropic tested this combination, with the restriction earlier in the same prompt, Claude Fable 5.2 still consolidated duplicated code in more than half of runs.

To keep changes minimal, the team should remove the ownership sentence. If it sits in the system prompt, they should make that edit for new conversations only, since resuming a stored one after changing `system` can return a 400 error.